At a small event venue, one employee works both bar and setup, and a contractor runs the sound. The owner wants Saturday's hours logged for each and proof that the entries took.

On native tracking (where `list_time_records` returns `shifts`), the Gusto notes in Anthropic's small-business plugin set these conditions for `record_time`. An `add` for a worker with several jobs refuses with `ambiguous_job` until one job is chosen, so the employee's entry needs bar or setup picked. An `update` also requires `job_uuid`. For the contractor, `job_uuid` is omitted.

Proof takes a second step, since the native response carries no resulting hours. The write is confirmed by re-reading `list_time_records`. The contractor's re-read shows the hours with blank clock times. The notes count that as success, not failure, and say not to write the entry again.